A Claude Code message beginning `This reload changes MCP tools (<server>)` signals that a plugin reload was not applied. It appears when the pending changes would add or drop a plugin MCP server or the `LSP` tool in a way that invalidates the prompt cache, so the next message would re-read the entire conversation. If that trade is acceptable, override the hold by running `/reload-plugins --force`.